Four GLib calls make up the event loop of the example Zoom Video SDK bot for Linux. `g_main_loop_new(NULL, FALSE)` builds the loop and stores it in `g_loop`. Next, `g_timeout_add(100, glib_timeout_callback, delegate)` registers a callback that receives the bot's delegate. The program then sits in `g_main_loop_run(g_loop)`, a blocking call whose thread is the one where SDK events are delivered. Once the loop quits, `g_main_loop_unref(g_loop)` follows. This is step 6 of `main.cpp` in the Session Join Pattern example of the partner-built Zoom plugin, in anthropics/knowledge-work-plugins.